# Grades 3–5 and Grades 6–8 Science Lessons Compared

Both middle grade bands in the science reference of Anthropic's `k12-lesson-plan-creation` skill use six phases, but several names and durations differ.

| Order | Grades 3–5 | Grades 6–8 |
|---|---|---|
| 1 | Launch Phenomenon, 5–10 min | Launch Phenomenon, 5–10 min |
| 2 | Investigation, 15–20 min | Investigation, 20–25 min |
| 3 | Sensemaking Discussion, 10–15 min | Argumentation Discussion, 15 min |
| 4 | Claim-Evidence-Reasoning Writing, 10 min | Claim-Evidence-Reasoning Explanation, 10 min |
| 5 | Model Update, 5 min | Model Revision, 5–10 min |
| 6 | Exit Ticket, 3–5 min | Formative Check, 5 min |

**Investigation.** In grades 3–5 this phase may be a lab, data analysis or scientific text analysis. Students get a clear SEP (science and engineering practice) role, namely planning an investigation, analyzing data or constructing an explanation from a text, and they record data in a structured format. For grades 6–8 the work is quantitative, the SEP is assigned explicitly, and mathematical reasoning is central, with graphs, rates, proportions and computational models as appropriate. These older students analyze and interpret data instead of only recording it.

**Look-fors.** Each band's plan names at least three, with specific behaviors and teacher moves. The grades 6–8 plan covers both the SEP in use and the foregrounded crosscutting concept.

**Written explanation.** Grades 6–7 use the Claim-Evidence-Reasoning format that grades 3–5 also use. Grade 8 introduces competing explanations, and students there must address and rebut an alternative explanation.